When Claude Code gets its credential from an Anthropic credential profile, two things together block it: the profile's saved login has expired, and no usable refresh credential is stored there for renewal. Claude Code then halts every request on the local machine and doesn't retry. The user sees either `Anthropic profile login expired · Re-authenticate your Anthropic profile` or `Login expired · Run /login to sign in again, or re-authenticate your Anthropic profile`.